Free, Pro, Max, and Ultra Claude accounts on a company's verified domains can be migrated into one chosen child organization. Whether a person selects Start fresh or Bring what you can, the personal account closes. Some things can't move, and anyone who wants to bring data needs a seat in the destination organization. Only domains verified at that point are covered. This process is a domain claim, and with centralized management (Enterprise plans, beta) parent owners and admins launch it from admin.claude.com rather than a child organization's settings.